**Picked the wrong use while linking**

A developer at a language-tutoring startup linked a Google Cloud project in Anthropic's Verification Portal last week. When the portal asked what the account is used for, he chose **Internal use** because his team builds in that project. Now he realizes that the project serves the tutoring app that paying students use, and he is hunting through the portal for a way to switch.

He needs Anthropic support for this. Once you have answered **Internal use** or **Customer use** for an AWS account or a Google Cloud project, changing the answer later goes through support.

His tutoring app fits **Customer use**, which means a product or service that people outside your business use. **Internal use** is for assistants, coding help, or data analysis for you or your team. He contacts Anthropic support and asks for the change to **Customer use**.